Grace spotted an improvement merged into the repository of a mature Model Context Protocol (MCP) add-on and updated her client to expect it. The servers she connects to still behave the old way.

The add-on is a Stable MCP extension, and the change she saw is in the `draft/` directory. Stable extensions are published as revisions keyed to core protocol revisions, at paths such as `specification/stable/<name>/2026-07-28/`. A published revision is immutable. Changes accumulate in `draft/` and take effect only with a new core protocol revision.

For any pair of peers, the extension's behavior is the behavior defined for the protocol revision they negotiate. If Grace's client and a server negotiate `2026-07-28`, her client should follow the extension revision published for `2026-07-28` and leave the draft text alone until a new core revision brings it into effect.